An offer letter is a contract, and once it has been sent its restrictive covenants, classification and jurisdiction-specific terms are hard to reset. On that reasoning, a user whose role is configured as Non-lawyer is asked whether an attorney has reviewed the offer before Claude gives a "Clear to send" recommendation or a final letter for signature. Without an explicit yes there is no "Clear to send" output, although a marked draft flagged for attorney review is allowed. Anthropic's employment-legal plugin (claude-for-legal) calls this the consequential-action gate of its hiring-review skill.